**Q: With 200 accounts on my list, I figure the Common Room watchlist skill loops through and queries each one. True?**

No. Step 1 of the watchlist skill tells Claude not to look accounts up one at a time. It runs one commonroom_list_objects query per kind of change, each scoped to the time window and to the whole watchlist. The scope is the watchlist's segment, through `groupSegmentId` or `memberSegmentId`, or its domains, through `companyWebsite`.

Before querying, Claude is to check commonroom_get_catalog for the fields that the workspace has, and never to guess them. The one exception to the batch approach is the detail lookups for the top accounts. Beyond those, the skill never falls back to one query per account.